**Q: I figured every Docker Compose host in a Claude Enterprise MCP tunnel deployment renews its own certificate. Our added host's cert is older than the first host's, though. Why?**

Renewal happens on the first host only, using the daily schedule created during setup. Hosts you add later don't renew anything. Each time the first host gets a new server certificate, you copy it to the added hosts.

This applies to the setup token and "Your own CA" options. To see which hosts are behind, run this on every host from the install's deployment directory:

```bash
sudo openssl x509 -in data/tls.crt -noout -enddate
```

The tunnel's page in claude.ai won't flag the stale host, since its warning leaves out the server certificate.